Updating a credential or domain entry in a Bundle through the Claude Tag API (beta, Claude Enterprise organizations only) is refused for an organization that uses customer-managed encryption keys (CMEK). The same refusal applies to adding a credential, a domain entry, a repository or a plugin. The organization's Anthropic account team can say which changes are open to it. In the response, the status is `400` and the error code is `cmek_operation_unsupported` or `cmek_not_ruled_out`.